# Design note: what MCP servers became responsible for in Claude Desktop v19.28495.1

MCP servers supply tools to Claude. Four changes in Claude Desktop v19.28495.1 (2026-12-15) affect how an organization writes and vets them.

**Defaults belong in the server.** Claude Desktop stopped filling in default values for optional arguments that Claude omits when calling a local MCP server. The filled-in values could clear fields or archive records. A server must now apply its defaults itself. One that merely lists a dry run as its default, without enforcing it, performs the real action.

**File transfer is all or nothing.** Third-party (3P) deployments gained `mcpFileUploadsEnabled` and `mcpFileDownloadsEnabled`, which both start off. They let Claude send a session's files to the `http` servers in `managedMcpServers` and save files that come back, though not in SSH or WSL sessions. Each key spans every such server, so all of them need to be trusted before it goes on.

**Interactive pages reach further.** In 3P deployments, a page from an MCP server became able to load from websites named only in its server's resource list. In Code, it can send Claude a message each time the person presses Allow once, and it can use tools of its own local server that the person switched off for Claude. Organization-level blocks on tools still hold.

**Servers can start earlier.** Also in 3P deployments, a new Code session in a folder on the computer became able to start while the person types. For a trusted folder, this means its MCP servers and hooks run even when no message is ever sent.